# Design note: gating a deploy in Claude Managed Agents with async tools

**Context.** Our Claude Managed Agents sessions are created with `async_tools={"type": "enabled"}`, so the agent keeps working while tool calls are open. It can start scripts that make tool calls of their own. A person must sign off before each deploy.

**Rejected: a separate "ask a person" tool.** With async tools, an approval holds one call and leaves the agent free. A custom tool that asks a human doesn't stop the other work either, so the deploy could go ahead while the question is unanswered.

**Rejected: treating that tool's result as sign-off.** A script can send a custom tool's result itself when its calls can use a credential that the API accepts for that purpose. Such a result proves nothing about approval. Any result that shows up before we send ours came from elsewhere, and the call ID doesn't identify the author of a later one.

**Chosen.** We put `always_ask` on the tool that performs the deploy. Checking the approval inside our own deploy code would be the other valid option.

**Credentials.** The agent gets no Developer API key and no Claude API access token, since a script holding either can confirm its own call. On a self-hosted worker, AWS or Google Cloud credentials give a script the same power, so tool calls run where neither those credentials nor the cloud metadata server are reachable.

**Remaining limits.** A confirmation covers the call's input only. Files, the shell's working directory and its variables can all be changed by other calls during the wait. A call we allow can start while an earlier one is still waiting, and the agent may find another route to the same goal before anyone answers.